**Can I turn my customized message sweep into something reusable, so I don't have to restate my rules?**

Yes, save it as a skill, a reusable version of the task that runs with your standards. In Claude Cowork, first tell Claude your own rules for the sweep of Slack, Teams and Gmail, such as which channels to include and which messages to skip. A few minutes of conversation covers it. Then send:

```
Make what we've done in this task so far into a skill called /message-sweep.
```

Look over the skill Claude produces, and save it yourself if Claude hasn't saved it already. From then on, /message-sweep runs with your rules.